Suppose Claude writes a stretch of text and also calls a tool within a single Messages API response. The response keeps those two things apart, with one unit for the text and another for the call, and it does the same for every further stretch of text or tool call. These units are content blocks. Code that wants to find the tool calls among them looks for the blocks whose type is `tool_use`.